Given a Claude workspace ID such as `wrkspc_01JwQvzr7rXLA5AGx3HKfFUJ`, a few lines of Python print each rate limit override stored on that workspace. No paging logic is needed, because iteration requests more pages as it goes. A key scoped to that single workspace won't work; the request needs Admin API credentials.

```python
import anthropic

client = anthropic.Anthropic()

for entry in client.organization.workspaces.rate_limits.list(
    "wrkspc_01JwQvzr7rXLA5AGx3HKfFUJ"
):
    for limit in entry.limits:
        print(entry.group.type, limit.type, limit.value)
```

The ID goes in positionally to the Rate Limits API method `client.organization.workspaces.rate_limits.list()`.